Model boundaries inside a streamed Claude Messages API response can be detected from the content blocks. With the `thinking-binding-controls-2026-08-01` beta header in place, a server-side fallback that occurs mid-stream also causes the `input_transformations` array to be repeated in the last `message_delta` event, where it holds the entries of the model that serves the response. The marker at each boundary comes in one piece with no deltas, and it is the `fallback` block.